A technical writer is compiling an internal list of Zoom Contact Center API calls from reference pages that were scraped, meaning collected automatically. Some entries say only `TODO`, and others look like error pages. He asks whether they belong in the list.

The samples validation in the contact-center skill of the Zoom plugin for Claude, a partner-built plugin in anthropics/knowledge-work-plugins, explains what he is seeing. It warns that scraped reference pages include parser artifacts, namely `TODO` and error pages, and that they should not be treated as canonical API surfaces.

The writer leaves those entries out and doesn't take the scraped pages as the authoritative definition of the API. To confirm a call, he follows the plugin's order for conflicts: current official docs, the current platform API reference, the latest shipped SDK headers/binaries, and then samples.